A roofing contractor uses Claude for his GoHighLevel to-dos, but today he needs something different: a look at a customer's invoice. None of the task features fits, and he is curious what else is possible.

For requests like this, the Task Manager for GoHighLevel plugin includes the more-gohighlevel-tools skill. It reads or changes any part of GoHighLevel other than tasks, and it shows everything MakeBox can do there. The plugin's listing puts MakeBox's tools at more than 700 actions, including contacts, calendars, deals and invoices. The skill's description says to use it when no other installed skill fits, and always before the first tool call. His invoice question falls outside the task skills, so this is the skill meant for it.